A film festival runs a public schedule assistant and a back-office subtitle checker under one Claude API organization. To keep the checker from crowding out visitors, a staff member switches it off by hand on busy evenings.

Workspace limits remove that chore. An organization can set spend limits and rate limits for each workspace, which protects its workspaces from overuse. With the checker in its own limited workspace, part of the organization's capacity stays available to the schedule assistant.

These settings only work downward: a workspace limit can't raise the organization's own limits, so it won't add capacity for opening night.

The platform matters too. On Claude Platform on AWS, per-workspace rate limits can't be configured. Spend limits aren't available for the default workspace on Claude Platform on AWS or on Claude Models on Google Cloud (Anthropic managed).